`CMA_MAIL__PORT` and the settings file key `mail.port` both name the SMTP server's port for a self-hosted Claude Managed Agents server. The default is `587`, so the setting can be left out when the SMTP server listens there. Whatever port is chosen, the server connects only with STARTTLS, and the SMTP server must offer STARTTLS with a certificate that the server trusts. The value `465` is not accepted: the self-hosted server doesn't start when `mail.port` is set to it.